**Q: Never seen `between_tools` before an error told me to send it. What is it, and are there strings attached?**

It's the thinking type that turns off up-front thinking on Claude Sonnet 5.5. That model rejects `"disabled"` with a message beginning:

```text
To turn thinking off on this model, send "thinking": {"type": "between_tools"} instead of {"type": "disabled"}.
```

Two conditions apply. First, send `thinking: {"type": "between_tools"}` at `high` effort or below, where effort is the `output_config.effort` setting. Second, it works only on Claude Sonnet 5.5. Any other model returns a 400 `invalid_request_error` starting with `"thinking.type.between_tools" is not supported for this model.` For those models, omit the `thinking` field or send a value that the model accepts.